The shared Compliance API rate limit is the only limit that calls to the three local session endpoints count against. These endpoints, which list sessions from Claude Enterprise users' machines, retrieve one session's metadata, and return its messages, all sit under `/v1/compliance/apps/sessions/local`. The remote session endpoints under `/v1/compliance/apps/sessions/remote` differ, because a second request budget applies to them.